**Who is offered secret references on claude.ai, and when**

Having the permission to save a secret reference isn't enough to see the option for it. A secret reference stores `secret:<id>` in claude.ai and leaves the value with the self-hosted Agent Proxy. The custom connector form offers it to someone who can manage the whole organization, while that person adds a credential to a Claude Tag bundle or replaces the secret of a bundle credential. An unrevoked, unexpired Agent Proxy key must also exist in one of the organization's self-hosted environments. The option appears as a checkbox labeled **Use secret references from your self-hosted agent proxy**.